**Claude Mythos models on Amazon Bedrock**

While planning a benchmark for a code-review bot, an engineer added Claude Mythos 5.1 and Claude Mythos 5 to the lineup and budgeted an afternoon to run everything from the team's AWS account. Both models are served by Claude in Amazon Bedrock on the `bedrock-mantle` endpoint, under the IDs `anthropic.claude-mythos-5-1` and `anthropic.claude-mythos-5`. They have limited availability, however, and access requires verification, so knowing the model ID is not enough to call them. The limited availability is described at `https://support.claude.com/articles/14604842`, and access criteria can be checked under Amazon Bedrock model access in the AWS console. The benchmark can begin with models that are open to all Amazon Bedrock customers, such as Claude Fable 5.1 (`anthropic.claude-fable-5-1`) or Claude Opus 4.8 (`anthropic.claude-opus-4-8`).